**Drain: a runner's graceful shutdown**

A drain is the graceful shutdown of a Claude Code self-hosted runner, the process that executes cloud sessions on your infrastructure. On `SIGTERM`, the runner stops accepting new sessions and then begins the drain. The exception is when `--defer-shutdown-max-min` is set, which delays the drain; that flag requires Claude Code v2.1.238 or later. Even with the delay, the runner takes no new work after the signal. Self-hosted environments are available in public beta on Team and Enterprise plans.